**Planning a warehouse join between Compliance API Activity Feed plugin events and Plugins API records for Claude Enterprise. Where will it break?**

Most rows join directly, because the plugin, version, and marketplace IDs in the events equal the IDs that the Plugins API returns. Three cases need special handling:

1. `plugin_installation_preference_updated` doesn't identify the plugin by `id`. Match on `name` together with `marketplace_id`.
2. In `claude_plugin_security_scan_completed`, the `plugin_version` value is not a version ID. No field of a plugin version corresponds to it, so don't join on it.
3. An event can refer to a marketplace that the Plugins API doesn't list, such as a marketplace of plugins that Anthropic publishes. Keep those rows even though the marketplace lookup finds nothing.